# Self-test: four questions on enabling dynamic workflows and their data status

Dynamic workflows is the Claude Managed Agents feature that lets an agent write a workflow (a program that runs many agents and combines what they return) and start workflow runs, which are executions of that program. Answer each question before checking the key.

**Questions**

1. Which beta header must a developer send so that an agent can write workflows and start runs?
2. True or false: dynamic workflows also require their own beta header, separate from the Managed Agents one.
3. Managed Agents is not eligible for zero data retention (ZDR). How many exceptions are listed, and what do they cover?
4. Claude Managed Agents as a whole is not eligible for HIPAA. Does dynamic workflows, as one feature within it, have a different HIPAA status?

**Answer key**

1. The header is `managed-agents-2026-04-01`. It is needed whichever model the agent uses, because dynamic workflows are in beta on every model.
2. False. The list of required beta headers has a single entry, and it is the Managed Agents header from answer 1. The feature itself is turned on or off with the `workflows` setting in the agent's `multiagent` block (`Workflows` and `Multiagent` in the C# and Go SDKs), which is agent configuration and not a header.
3. One exception is listed: self-hosted Managed Agents under Legacy ZDR. Both parts of that description belong to the exception. Outside it, Managed Agents, workflow runs included, is not eligible for ZDR.
4. No. The lack of HIPAA eligibility applies to all Managed Agents sub-features, so dynamic workflows share it. The exception in answer 3 concerns ZDR only.